**Our request logs show no `anthropic-beta` header on model lookups since we upgraded the Ruby SDK. No exceptions anywhere. What's going on?**

You are probably passing `betas:` to the non-beta Models methods. In the Claude Ruby SDK for API version `2026-10-21`, `client.models.retrieve` and `client.models.list` no longer take `betas:`. Passing it doesn't raise, but it no longer sets the `anthropic-beta` header, so the request goes out without your beta.

Call the same methods on `client.beta.models`:

```ruby
# Before
page = client.models.list(betas: [beta])

# After
page = client.beta.models.list(betas: [beta])
```

Since no error points to the affected lines, search your code for `betas:` on `client.models`. The beta methods return `Anthropic::Beta::BetaModelInfo` rather than `Anthropic::ModelInfo`.